`invites.create`, called on `client.organization` in the Python SDK, asks the Claude Admin API to invite someone by `email` with a given organization `role`. The invite it returns exposes `id`, `email`, `status` and `expires_at`. Inviting a member counts as a sensitive action, and by default a Claude Console organization accepts nothing but an `org:admin` access token for it. Put that token in `ANTHROPIC_AUTH_TOKEN` and unset `ANTHROPIC_API_KEY`.

```python
client = anthropic.Anthropic()

invite = client.organization.invites.create(email="user@example.com", role="developer")

print(f"id: {invite.id}")
print(f"status: {invite.status}")
```